**Q: The Claude model I want isn't among the ones supported on `bedrock-mantle`. Does that mean Amazon Bedrock doesn't have it?**

Not necessarily. Amazon Bedrock exposes Claude on two endpoints: `bedrock-mantle` for the Messages API, and `bedrock-runtime` for the `InvokeModel` and `Converse` APIs. Their model lineups differ, so a model that is missing from `bedrock-mantle` may be served on `bedrock-runtime`. Claude Fable 5.2 and Claude Mythos 5.2 are two such models: Amazon Bedrock serves them on `bedrock-runtime` only.

To settle it for your model, open "Endpoint availability by models" in the AWS documentation, which shows the endpoint that serves each one: https://docs.aws.amazon.com/bedrock/latest/userguide/models-endpoint-availability.html